“The Claude Platform organization on this account is already managed under another Verification Portal profile” is one of the messages that **Refresh** can return for a linked cloud account (an AWS account, Google Cloud project, or Azure subscription) in the Verification Portal. With this result, the refresh hasn't linked the organization. Two paths are open: sign in as an admin of that Claude Platform organization, or contact Anthropic support.